The support lead for a classroom quiz generator is writing onboarding text about linking a school district's Claude account. The draft mentions an "administrator," and districts will ask whether that means their IT manager, the finance officer, or whoever administers the quiz product.

Claude Platform OAuth (beta) gives the word a precise meaning. An administrator is a member of a Claude organization, meaning an organization account with Anthropic, who holds either the Admin role or the Billing role. One of the two roles is enough to fit the term.

The definition depends on membership and role inside the Claude organization, so a job title or an admin setting in the quiz product has no part in it. The onboarding text can spell this out as "a member of your Claude organization with the Admin or Billing role." This meaning of the term applies only to Claude Platform OAuth.